Credential requirements that vary from one kind of resource to another, and the ability to import resources created earlier, are two traits of one way to manage Claude Platform. Anyone adopting it should check which credentials each resource kind calls for and not assume that a single set covers them all. The tool in question is Terraform, which can manage Claude Platform resources.